**I've been adding up the input tokens I send to estimate how much of Claude's task budget is used. Is that sum the right number?**

It is not, because repeated messages inflate it. Consider a three-request agentic turn on the Claude API with the task budgets beta (header `task-budgets-2026-03-13`) and a `task_budget` whose `total` is 100000, the advisory token allowance for the loop. The client's payloads are roughly 20, 7,800 and 13,000 input tokens, about 20,820 altogether. The budget is charged 19,000. In that turn the original user message goes out three times and the first assistant message goes out twice, but each is counted a single time. The charge reflects generated tokens and newly seen content such as tool results, so it doesn't equal the cumulative payload.